Per-subscription retention settings control what Anthropic retains from calls to Claude through Microsoft Foundry. Anthropic configures them, and it does so for each Azure subscription. A customer who wants to know the settings of a given subscription contacts either the Anthropic account team or the Microsoft seller. Data retention settings from a Claude Console organization don't apply to these calls.